Claude Platform on AWS and Amazon Bedrock coexist, yet they differ in three ways that affect code. First, the region must be supplied: the `us-east-1` fallback that `AnthropicBedrock` has is absent. Second, model IDs are bare first-party strings such as `claude-opus-5-6`, and the `anthropic.` prefix must not be added. Third, Bedrock's feature-availability restrictions don't carry over. Anthropic operates Claude Platform on AWS and its API surface matches first-party with same-day parity, apart from per-feature exceptions, whereas AWS runs Bedrock.